**SDK tool runners, environment workers and auto mode**

The tool runners and environment workers in the latest SDKs, as of Anthropic's December 9, 2026 announcement, check `evaluated_permission` for the developer on custom tool calls in Claude Managed Agents. That value, found on each `agent.custom_tool_use` event, is `allow`, `ask` or `deny` and carries the server's judgment of the call. Older tool runners and environment workers can run calls that were denied, so Anthropic tells developers to update first, before using auto mode for custom tools, which is in beta.